Before deleting a stored file by ID, a cleanup script might print what the file is called and what type it has. The Claude Files API answers both questions through one Python SDK call, `client.files.retrieve_metadata`, whose result exposes the name as `filename` and the MIME type as `mime_type`.

```python
file_id = "file_011CNha8iCJcU1wXNR6q4V8w"
file_info = client.files.retrieve_metadata(file_id)
print(file_info.filename, file_info.mime_type)
```

SDK 0.124.0 or later supports this on `client.files` with no beta header. On Amazon Bedrock and Google Vertex AI, the Files API is not available.